Craig Falls, Head of Quantitative Research at the trading firm Jane Street, compared Claude models in Anthropic's case study on the firm. He said: "In internal benchmarks, Claude Fable 5.1 solves more of our coding problems than Fable 5 or Opus 5, and achieves state of the art on trading intuition." The claim is his and rests on Jane Street's own internal benchmarks.